The fragua-data-spain-governance skill is one of two skills in Fragua Data Spain, a Claude marketplace plugin offering Spanish real estate insights from Fragua by Atlas Real Estate Analytics. It guides Spanish real-estate analyses that use Fragua Data Spain. The areas it covers include valuations, comparables, cadastre, market metrics, demographics, demand, land developments, senior living, flex living and PBSA.